`ensureHDContainer` is a helper shown in the HD video resolution guide of the Zoom plugin for Claude. It takes a container element and a target resolution that defaults to 720. For a target of 1080 it sets the minimum width and height to 1920×1080 px, and for any other target to 1280×720 px. It also sets the aspect ratio to 16/9.

```javascript
function ensureHDContainer(container, targetResolution = 720) {
  const minWidth = targetResolution === 1080 ? 1920 : 1280;
  const minHeight = targetResolution === 1080 ? 1080 : 720;
  
  container.style.minWidth = `${minWidth}px`;
  container.style.minHeight = `${minHeight}px`;
  container.style.aspectRatio = '16/9';
}
```